**How the Electron Meeting Embed flow ends**

Electron Meeting Embed, the Zoom plugin's use case for running Zoom meetings inside a desktop Electron application, closes its typical flow with a fifth step: "App leaves and performs explicit SDK cleanup." The step has two parts. The Electron app leaves the meeting, and it also explicitly cleans up the Meeting SDK that it initialized earlier. The Zoom plugin is a partner-built Claude plugin in the anthropics/knowledge-work-plugins GitHub repository.